**Q: Do I need a separate mailbox for Claude for each tool we connect to Claude Tag? Does the address have to follow a special format?**

One mailbox covers everything, and any address works. In your company's email admin console, create a new user for Claude the same way you would set up a mailbox for a new hire, for example `claude@yourcompany.example.com`.

Claude Tag keeps that single address for every tool where it gets an account of its own, which means tools other than GitHub. All tool invitations and verification emails for Claude arrive in that inbox, and you open invitations from there to finish creating each account. When you connect another tool, you skip this step and start by adding Claude as a member.